Release notes for a mobile game are bullet points, many of them fragments like "Archer range +2" and a few running to three sentences. A community bot answers players' questions from them, and the developer wants each piece of evidence to be exactly one bullet. Adding periods to steer the splitting feels fragile.

In the citations feature of the Claude API, plain text and PDF documents are automatically chunked into sentences, which sets the smallest citable unit. For more control over that granularity, as with bullet points or transcripts, custom content documents are the right type. The API uses their content blocks as they are and does no further chunking.

The developer puts each bullet in its own content block and sets `citations.enabled=true` on the document. Citations from a model such as `claude-opus-5-6` then give a 0-indexed content block range, which maps to the bullet list.